**Which Anthropic Technology Does What in IFS Nexus Black's Work**

IFS Nexus Black, the maker of the Claude-based industrial assistant Resolve, draws on four Anthropic technologies. Anthropic's customer story on the company ties each to a different problem.

| Problem | Technology |
|---|---|
| Spotting trouble in images and sensor data | Claude's multimodal capabilities |
| Connecting systems, including old ones | Model Context Protocol (MCP) |
| Handling decades of industrial data | Skills |
| Coordinating multiple workflows | Agent SDK |

**Images and readings.** Multimodal capabilities let a model work with more than text. Resolve uses Claude's to analyze thousands of equipment images, correlate sensor readings, and connect patterns across visual inspections and operational data. The aim is to catch problems before they become failures.

**Disconnected systems.** Anthropic built MCP and released it as open source. According to the story, the protocol makes connections between systems easier, including legacy infrastructure that has traditionally been hard to integrate. Claude can then bridge data silos, the isolated stores of information that have long complicated industrial operations.

**Too much documentation.** Decades of industrial data bring complex context with them. IFS uses Claude's Skills to manage that context, so that engineers receive relevant, accurate information without drowning in documentation.

**Work that spans several steps.** The IFS Nexus Black team used Anthropic's Agent SDK to develop agentic capabilities that can coordinate across multiple field service workflows. These run from initial diagnostics to parts ordering and final verification. The possible use cases extend from the factory floor to disaster recovery efforts.